**Running sessions against a shared disk of EDGAR data**

A financial analyst wants several agent sessions to work from one shared set of EDGAR data instead of each starting in a local container. The `archil/` demo among the self-hosted sandbox demos in anthropics/claude-quickstarts is built for this.

Its host side matches the Docker demos: a poller claims Managed Agents sessions from a self-hosted environment. The handler is `on-work.py` instead of `on-work.sh`. Each claimed session runs in an Archil persistent sandbox with a shared EDGAR disk, not in a local container.

The demo needs more preparation than the Docker ones. She needs extra Archil credentials, described in the demo's README, then the dependencies and a data load that is run only once:

```sh
pip install -r requirements.txt
python seed.py
```

To create sessions she uses `./fanout.sh`, which wraps the `ant beta:sessions create` command.